A developer building a code migration tool notices something odd in the logs. When Claude pauses partway through rewriting a large file and the tool continues the response, the follow-up request reports more input tokens than the prompt the developer wrote.

This is expected with Resumable Messages, the beta feature of the Claude API (beta header `resumption-2026-10-08`) that continues a turn through resuming requests. On a resuming request, the earlier output that the model sees is billed as input. The incomplete block, meaning the piece of the response that was unfinished at the pause, counts toward `input_tokens`.

For the migration tool, the half-written file was output on the first request and is input on the next. It does not count toward `output_tokens` a second time. A cost forecast should include that earlier output in the input of each resuming request.